# Comparison: listing groups and getting a group in the Claude Compliance API

List Compliance Groups and Get Compliance Group are two read operations in the Groups part of the Claude Compliance API. They share a method and a path prefix, and they differ in scope.

| | List Compliance Groups | Get Compliance Group |
|---|---|---|
| Method | GET | GET |
| Path | `/v1/compliance/groups` | `/v1/compliance/groups/{group_id}` |
| Identifier in the path | None | `group_id` |
| Purpose | Lists groups | Retrieves a single group |

The listing operation names no particular group. Its full form is `GET /v1/compliance/groups`, with nothing after the final word. The retrieval operation extends that path by one segment, `{group_id}`, which is a placeholder for the identifier of the group being requested. A caller writes the identifier in that position to say which group to retrieve.

A similar pair of words appears among the response objects, the named types that describe returned data. The Groups reference defines two of them:

- `GroupListResponse`
- `GroupRetrieveResponse`

Each is declared as an object, and each carries the same one-line description: "Group information for compliance responses."

The vocabulary differs slightly between operations and objects. "List" occurs both in the operation name List Compliance Groups and in the object name `GroupListResponse`. The single-group operation is titled with "Get", whereas the other object's name uses "Retrieve", as in `GroupRetrieveResponse`.